**Why an exact conversion is still withheld**

Converting minutes to hours involves no uncertainty, but doing it quietly would conceal a disagreement that a person should see. Suppose a routing lists one part's operation in minutes while the operation actuals for that same part and operation are in hours. Claude for Manufacturing leaves both values in the dataset as originally written and places a flag on each of the two rows that names both units. This handling is specified in the plugin's data-consolidate skill.